**The `content` array of an MCP tool result**

`content` is the array of content objects that a Model Context Protocol (MCP) server returns in the result of a `tools/call` request. Because it is an array, a tool can give rich, multi-format responses with text, images, resources and more. This protocol version 2026-07-28 response from a weather tool holds one text object:

```json
{
  "jsonrpc": "2.0",
  "id": 3,
  "result": {
    "resultType": "complete",
    "content": [
      {
        "type": "text",
        "text": "Current weather in San Francisco: 68°F, partly cloudy with light winds from the west at 8 mph. Humidity: 65%"
      }
    ],
    "_meta": {
      "io.modelcontextprotocol/serverInfo": {
        "name": "example-server",
        "version": "1.0.0"
      }
    }
  }
}
```